Suppose a Claude for Government administrator has an Authorization header saved for the agency's telemetry collector and wants to add a second header. Entering only the new one and saving would drop the Authorization header, because the entered headers replace the whole saved set. Both must be entered together. This replace-on-save behavior belongs to the **Telemetry headers** setting on the admin portal's **Config** page, and it applies equally when a single header's value is being changed.